An editor at a magazine asks Dario which model Claude uses in the fact-checking channel on Slack. Dario calls Get Slack Channel in the Claude Tag beta API:

```
GET /v1/organizations/claude_tag/slack_channels/{id}
```

The `model` setting comes back null. By default, `settings` holds only what the channel itself stores, so a null there means the setting is not set on the channel and is inherited. It does not answer the editor's question.

Dario repeats the call with `include_inherited=true`. Now `settings` holds what applies in the channel once the settings levels above it are taken into account. If one of those levels could not be read, the request fails with 503 rather than resolve against it.